# Worked example: an unresponsive app driving a Claude Agent SDK session

A TypeScript application uses the Claude Agent SDK and registers hook callbacks, which are functions that run on agent events. It has two `SessionStart` hooks (A and B), one `PostToolUse` hook and two `Stop` hooks (C and D). Hooks A and C and the `PostToolUse` hook hang past their timeouts. Claude Code is v2.1.273 or later. `SessionStart` callbacks exist in the TypeScript SDK only.

1. **Session start.** Hook A times out and counts as returning no output. The session continues with hook B's output. As the first `SessionStart` timeout in the main session, it also adds an `SDKInformationalMessage` object to the message stream, saying that the app driving the session didn't respond.
2. **After a tool call succeeds.** The `PostToolUse` callback times out. Claude Code keeps the tool result and the turn continues. A `PostToolUseFailure` timeout is handled the same way.
3. **Stopping.** Hook C times out and counts as no decision. If hook D returned a decision, that decision applies. Otherwise the agent stops as if C had allowed it. `SubagentStop` follows this rule for subagents. Because `Stop` is a different hook type from `SessionStart`, a second `SDKInformationalMessage` arrives.
4. **A later stop.** Hook C times out again. No new informational message arrives, since at most one is sent per hook type while the app stays unresponsive.

Before Claude Code v2.1.273, step 3 differed: C's timeout counted as a failed hook run, and D's decision was discarded.